**Q: Looking at the law-student commands in Claude for Legal, it seems `session` and `study-plan` run on the same underlying skill. Have I read that correctly?**

A: You have. In the law-student plugin of Anthropic's Claude for Legal repository, one skill named study-plan backs both commands. `/law-student:study-plan` builds a long-term study plan or updates an existing one. `/law-student:session` runs a focused session of N questions and then updates the plan. So the first command handles long-range planning, and the second is a practice round that also revises that plan.

| Command | Skill |
|---|---|
| `/law-student:study-plan` | study-plan |
| `/law-student:session` | study-plan |